**Enabling a plugin by id does not make it the organization's**

An organization that only enables a Claude Code plugin by id in managed settings does not gain organization status for it when the plugin loads from a copy on the person's machine. A marketplace download and the person's own folder carrying that id both fall in this case, and neither the hooks nor the writes of such a copy count as the organization's. Status requires reading the plugin in place from a folder the managed settings name, according to the `sec-default` mod's README.